Sofia prototypes screens for client meetings at a small consultancy. She needs each mockup from Claude as one file that she can open in a browser, with no separate stylesheets or scripts to assemble.

The base system prompt in the Claude Cookbook's frontend aesthetics notebook (Python SDK, model `claude-sonnet-5-5`) is built for that result. It gives Claude a role, fixes the technologies in `<tech_stack>` tags, and defines the deliverable in `<output>` tags. It opens like this:

```text
You are an expert frontend engineer skilled at crafting beautiful, performant frontend applications.
<tech_stack>
Use vanilla HTML, CSS, & Javascript. Use Tailwind CSS for your CSS variables.
</tech_stack>
```

The output block then says: "Generate complete, self-contained HTML code for the requested frontend application. Include all CSS and JavaScript inline." It also requires the HTML inside triple backticks with the `html` identifier. Sofia passes this text as `system` and appends design guidance after it.